**Giving Claude computer or browser control later in a conversation**

An application that wants to add the browser use or computer use tool partway through a Claude API conversation has to plan for it in the first request. Sending the definition inline, inside a `tool_addition` block as a `tool_definition`, is not possible for either tool while `inline-tools-2026-09-15` is in beta. The working route has two steps: list the tool in the `tools` parameter, and later point to it by name from a block in a system-role message.

```python
{"type": "tool_addition",
 "tool": {"type": "tool_reference", "name": "<name from tools>"}}
```

The pointer in this Python snippet is called a `tool_reference`.